To get Anthropic's skills and commands for shopping and merchant agents into Claude Code, a developer first registers the anthropics/commerce-agents repository as a plugin marketplace, naming either the repository or the path of a local clone:

```bash
claude plugin marketplace add anthropics/commerce-agents
```

After that, one more command installs the plugin:

```bash
claude plugin install commerce-builder@claude-commerce-agents
```

The plugin those two commands install is commerce-builder, which holds six skills and four commands.